# Checklist: asking for help with an MCP problem

Use this list when a Model Context Protocol (MCP) integration fails and you are thinking of asking others.

## Before you post

- [ ] I checked the server logs.
- [ ] I tested with the MCP Inspector, the interactive UI for exercising a server.
- [ ] I reviewed the configuration.
- [ ] I verified the environment.

## What to attach

- [ ] Log excerpts
- [ ] Configuration files
- [ ] Steps to reproduce
- [ ] Environment details

If your client is Claude Desktop, these commands display the MCP logs from which you can take an excerpt.

```bash
# macOS
tail -n 20 -F ~/Library/Logs/Claude/mcp*.log

# Linux
tail -n 20 -F ~/.config/Claude/logs/mcp*.log
```

```powershell
# Windows (PowerShell)
type "$env:AppData\Claude\logs\mcp*.log"
```

## Security pass

- [ ] The logs are sanitized.
- [ ] Credentials are protected, including any API key in a configuration file's `env` block.
- [ ] Personal information is masked.

Access control is the other security concern during debugging. Verify permissions, check authentication, and monitor access patterns as part of your investigation.

## Where to post

MCP has two support channels, both on GitHub:

- Issues: https://github.com/modelcontextprotocol/modelcontextprotocol/issues
- Discussions: https://github.com/modelcontextprotocol/modelcontextprotocol/discussions